`client.organization.retrieve()` in Anthropic's Python SDK calls the organization info endpoint of the Claude Platform Admin API. The result has `id` and `name` attributes. No credential appears in the code, because the default client reads an Admin API key from `ANTHROPIC_API_KEY` or an access token from `ANTHROPIC_AUTH_TOKEN`.

```python
client = anthropic.Anthropic()

organization = client.organization.retrieve()

print(f"id: {organization.id}")
print(f"name: {organization.name}")
```